The last time an engineering manager at a retailer introduced a new tool, questions arrived by direct message, hallway chat and three different team threads, and half of them sat unanswered for days. She wants the arrival of Claude Code, Anthropic's AI coding agent, to go differently.

The pre-send checklist in the Claude Code communications kit addresses this with two items. First, create a `#claude-code` channel before the announcement goes out and link it in the message, so questions have one place to land. Second, name an owner for that channel for the first 48 hours, because unanswered launch-day questions kill momentum. She creates the channel, asks a senior engineer to watch it for those two days, and puts his name into the announcement's line: "Where to go with questions: `#claude-code`. [Owner name] is watching it this week."